**Q: We've shipped form-style elicitation in our MCP server for a while. When SEP-1036 added URL mode, how much did the form request itself change?**

One field was added. In the Model Context Protocol proposal SEP-1036 (2025-07-22), the only change to form elicitation requests is a `mode` field in the params of `elicitation/create`. For a form, which collects structured data in-band through the MCP client, its value is `"form"`:

```json
{
  "jsonrpc": "2.0",
  "id": 1,
  "method": "elicitation/create",
  "params": {
    "mode": "form",
    "message": "Please provide your GitHub username",
    "requestedSchema": {
      "type": "object",
      "properties": {
        "name": {
          "type": "string"
        }
      },
      "required": ["name"]
    }
  }
}
```

The `message` and `requestedSchema` params carried over from the existing specification unchanged. SEP-1036 does not reflect protocol changes made after it was finalized, so compare your requests with the current MCP specification and its changelog.